Decide how workloads will be divided among Claude API organizations before enabling a setting that no administrator can later turn off. The setting is enforced for the organization as a whole, so general-purpose API access belongs in one organization and access for protected health information (PHI) belongs in another whenever both are needed. This permanent, organization-level configuration is HIPAA readiness.